**What background does Anthropic give for why Travelers is deploying AI so widely?**

Anthropic's case study on Travelers points to work the company did before its Claude rollout. By that account, Travelers spent the past decade developing an innovation skill set, which the case study calls a competitive advantage. Travelers is now applying that "hard-won know-how" to deploy AI broadly and strategically across its business. The Claude deployment is presented as part of that effort: it started in January 2026 with nearly 10,000 engineers, data scientists, analysts and product owners, and has since reached nearly 25,000 employees.